`CodeExecutionTool20260120` is the `tools` entry for version `code_execution_20260120` of the code execution tool in the Claude Messages API. It adds REPL state persistence to version `code_execution_20250825`. With that feature, Python interpreter state, such as variable bindings, persists across requests that reuse the container. The persistence applies with programmatic tool calling. Anthropic's API reference describes `CodeExecutionTool20260521` as a code execution tool with REPL state persistence too.